**Reimagining workflows: the argument of Chapter 05 of Anthropic's Enterprise AI Transformation Guide**

Chapter 05 of Anthropic's Enterprise AI Transformation Guide is titled "Building an AI-first enterprise: real-world examples from Anthropic." Its argument is that a company moving from AI experimentation to AI-native operations gets its most dramatic gains by reimagining entire workflows around AI capabilities, not from isolated use cases. Anthropic uses its own operations as the illustration.

The chapter describes a shared technical base beneath varied work. Teams at Anthropic from Engineering to People Operations use Claude to build agents that work across long time horizons, to manage in-depth knowledge bases, and to tackle function-specific tasks. All of them rely on the same core agentic building blocks.

Engineering shows what a reimagined workflow looks like. Anthropic says its engineers treat Claude Code as their first stop for any development task, whether a bug fix, feature development or running analysis. An engineer who rotates onto a new team, or who opens unfamiliar code, uses Claude Code to learn which files need modification and what changes are required. According to Anthropic, this eliminates hours of manual navigation and the tedious process of copying snippets into Claude.ai for context.

Anthropic reports that the effect goes beyond speed to the range of work engineers accept. Developers previously delegated certain bug fixes and incident investigations because building context in an unfamiliar part of the codebase would take too long. With Claude Code, they now go into those parts of the code themselves.